**Why a message between Claude Code sessions can wait for approval**

A message from one Claude Code session to another doesn't always arrive on its own. If the recipient runs with bypassed permissions, Claude Code holds the message for your approval, while recipients that aren't bypassing permissions get theirs through auto-delivery. This split was introduced on August 7, 2026, in Claude Code 2.1.224, together with the two settings named `crossSessionInbound` and `dialogExpiry`.